**Controlling Grep, Glob, LSP, Write or NotebookEdit by path**

When the goal in Claude Code is to control a file tool on certain paths, the permission rule often carries another tool's name. Grep, Glob and LSP share a format with the Read tool, so a path pattern for them is written like `Read(~/secrets/**)`. Write and NotebookEdit share a format with the Edit tool, which makes `Edit(/src/**)` the shape of rule that covers all three on those paths.